**If I reach Synapse through Claude using the Synapse.org plugin, I assume the responsibility for following Synapse's rules shifts away from me. True?**

That assumption is mistaken. The Synapse.org listing in the Claude marketplace tells users, "You remain responsible for compliance with any data use restrictions and Synapse Terms of Service." The obligation has two parts. One is compliance with any data use restrictions. The other is compliance with the Synapse Terms of Service, which are published at https://www.synapse.org/TrustCenter:TermsOfService. Searching Synapse or exploring its datasets through the plugin in Claude leaves both responsibilities with you as the user.